No two conferences need the same help. One calls for someone to compare shuttle companies, the next for someone to draft speaker bios. The builder of an event-planning tool cannot register a helper in advance for every such job.

Claude Managed Agents (beta) covers this with `subagents.inline_agents` in the `multiagent` block. It is on by default and lets the coordinator delegate to agents that it defines itself, in addition to the stored agents on its roster. Leaving the setting out keeps it on. In Python:

```python
multiagent = {
    "type": "multiagent_20261001",
    "subagents": {"type": "enabled", "predefined_agents": [venue_scout.id]},
}
```

These self-defined agents run on the coordinator's model with all of its tools. Under a `claude-opus-5-6` coordinator they run on `claude-opus-5-6` too, so they are neither cheaper nor more narrowly equipped. Setting `inline_agents` to `{"type": "disabled"}` restricts the coordinator to its listed agents.